# Picking a Sonnet or Haiku model for a long-running Claude chat agent

Suppose an agent on the first-party Claude API needs four capabilities: system messages added mid-conversation, turn-scoped system messages, per-message effort and `thinking.display: "updates"`. The Sonnet and Haiku models compare as follows.

| Capability | Sonnet 5.6 | Sonnet 5.5 | Sonnet 5 | Haiku 5.5 |
|---|---|---|---|---|
| Mid-conversation system messages (GA) | Yes | Yes | No | Yes |
| Turn-scoped `clear_at` messages (beta) | Yes | Yes | No | Yes |
| Per-message `effort` (beta) | Yes | Thinking on only | Not listed | Thinking on only |
| `thinking.display: "updates"` (beta) | Yes | With adaptive thinking | Not listed | Not listed |

**One list, three features.** Mid-conversation system messages, mid-conversation tool changes and `clear_at` messages share a model list. Beyond the models marked above, it holds Claude Opus 5.6, 5.5, 5 and 4.8, Claude Fable 5.2, 5.1 and 5, and Claude Mythos 5.2, 5.1 and 5. Turn-scoped messages need beta `mid-conversation-system-clear-at-2026-08-21`.

**Effort.** It goes in a system message's `output_config`, under beta `mid-conversation-output-config-2026-07-01`. Claude Sonnet 5.5 answers with a 400 when thinking is `between_tools`, and Claude Haiku 5.5 does so when thinking is `disabled`. Claude Fable 5.2 and 5.1, Mythos 5.2 and 5.1, and Opus 5.6, 5.5 and 5 also support it.

**Thinking updates.** Send beta `thinking-display-updates-2026-08-18`, or `"updates"` is refused as an unknown `display` value. The other supported models are Claude Fable 5.2, 5.1 and 5, Mythos 5.2 and 5.1, and Opus 5.6 and 5.5.

Of the four columns, Claude Sonnet 5.6 is listed for everything without a thinking condition.